Fatima administers Claude Code for an engineering department. Skills arrive from repositories and plugins, and some run shell commands the moment they are invoked. She wants that switched off everywhere, with no way for individuals to turn it back on.

Those commands come from dynamic context injection, the `` !`<command>` `` placeholders that run before a skill's content reaches Claude. One setting disables them:

```json
{
  "disableSkillShellExecution": true
}
```

It covers skills and custom commands from user, project, plugin, synced and additional-directory sources. Each command is left unrun, and `[shell command execution disabled by policy]` appears in its place. Bundled skills and managed skills are not affected.

The key goes in Claude Code settings, and it is most useful in managed settings, where users cannot override it. That is where Fatima should put it.